**Tools of the Carrefour plugin**

The Carrefour plugin for Claude, a grocery shopping plugin in the Claude marketplace, provides eight tools. Its listing gives them by name in this order:

- `set_pickup_mode`
- `search_store`
- `set_store`
- `auto_select_delivery_location`
- `get_user_info`
- `search_products`
- `search_multiple_products`
- `add_to_cart`

Three of the names begin with `search_` and two begin with `set_`. The list opens with `set_pickup_mode` and closes with `add_to_cart`.